**Five controls on Claude's work at an investment firm**

Anthropic's guide "The AI investment firm" names five controls on the work Claude does inside a firm: access follows existing permissions, exact calculations run as code, agents stay out of production paths, a person signs off, and everything is recorded.

The first control concerns reach. Connectors link Claude to a firm's systems, and those that each person signs in to carry that person's existing permissions. Claude therefore reaches only what the signed-in person can reach. Agents are limited as well: each one gets only the access its task needs, set by team and business unit.

The second control covers numbers that have to be exact. Limit checks, fee calculations and reconciliations run as deterministic code, meaning code that returns the same result for the same input, so it can be tested and audited. Claude's part is to write the code, write the tests and explain what the code flags.

Under the third control, an agent that investigates an execution problem works with read-only access and stays out of the latency-critical path. It proposes a fix as a pull request, which an engineer reviews.

The fourth control leaves responsibility with people. The guide states that Claude doesn't provide investment, legal, tax or compliance advice, and that each firm remains responsible for its decisions and regulatory obligations. A person reviews and approves the work before it goes to a client, gets filed or is acted on.

The fifth control, recording, covers prompts, responses and the reasoning that agents log.